`/generate-status-report` is a skill included in the Atlassian MCP plugin, which connects Claude Code to Atlassian Cloud products. It creates project updates and publishes them. A related example prompt in the plugin's Claude marketplace listing reads "Generate a weekly status report for the Engineering project and publish to Confluence".

```
/generate-status-report
```